An integrations developer built a button that removes a credential from a Claude Tag Bundle. When the call fails, her interface shows only "403", and coworkers keep asking what that means. She had started matching words in the raw response text to guess the cause.

A dedicated field does this job. For the beta Delete Bundle Credential endpoint of the Claude API (`DELETE /v1/organizations/claude_tag/bundles/{bundle_id}/credentials/{credential_id}`), each endpoint-specific error is identified by the value of `error.details.error_code` in the response body. The status alone is ambiguous: `api_key_scope_missing` and `claude_tag_writes_not_enabled` both arrive with HTTP 403, while `bundle_on_call` and `credential_read_only` share HTTP 400.

Her handler should read `error.details.error_code` and choose a message from it. It also needs a fallback branch, because this method, like any other, can return the Claude API's general HTTP errors as well.